**There's one tool in a connector that I want Claude to check with me about every single time. Possible?**

Often, yes. Open the connector's **Permissions** tab in Claude and set that tool to **Always ask**. Once the setting is enabled, Claude is built to ask before each use of the tool.

A few limits apply. Not every account has the **Always ask** option, so you may not see it. There are exceptions to the behavior, so don't treat it as absolute. On Team and Enterprise plans, your organization's settings come first. Also, don't confuse it with **Needs approval**: in Auto permission mode, tools set to **Needs approval** can run without asking unless an automated safety check flags the action.